**Change plan: putting an Inference hooks server behind a new gateway**

*Scope.* An illustrative Claude Enterprise organization is moving its AI security server, the HTTPS service that returns allow or deny verdicts for Inference hooks, behind a new gateway. **Enforce verdicts** is on and the mode isn't shadow mode, so some errors count toward the circuit breaker that halts enforcement after sustained server failures.

| Risk | Entry in **Recent errors** | Counts |
| --- | --- | --- |
| URL saved with port 8443, with `http://`, or unparseable | `DlpWebhookBlockedError`; no request is sent | No |
| URL host is `10.0.0.5`, `localhost` or an IPv6 address | `DlpWebhookDisallowedAddressError` | Yes |
| New hostname resolves to a private address | `DlpWebhookTransportError` | No |
| Old address redirects to the new one | `DlpWebhookStatusError` (any non-200 status) | Yes |
| Gateway rejects large bodies | `DlpWebhookStatusError`, possibly showing `HTTP 413` · `1.3 MB` | Yes |
| Gateway returns its own 200 page, or a body above 64 KiB | `DlpWebhookResponseError` | Yes |

In shadow mode, every row would read No.

*During the cutover.* Watch **Endpoint status**, which reads Healthy, Tripped, Not enforcing, or Not configured before an endpoint is saved. Watch **Failures per minute** too, which averages the last 2 minutes. **Block rate** appears only while the rollout percentage is under 100.

*Evidence.* Note the errors as they appear. Only the 10 newest failures are kept, and the list empties an hour after the last one. Entries give a time, a type and a category, but never the endpoint URL or request content, so write down when the URL changed.

*Sign-off.* Confirm traffic in the server's own logs. The panel is best-effort and displays zero failures and no errors if Anthropic can't read the counters.